Before rolling out a new tool, Ingrid, who manages technology for a law firm, asks whether work on one client's engagement could pull in material from another client's folder. For the regulatory-legal plugin in Anthropic's claude-for-legal repository, the matter-workspace skill answers through one setting. The plugin's practice-level CLAUDE.md has a `Cross-matter context:` flag, where a matter is a single client engagement with its own folder under `matters/`.

The flag is `off` by default. According to the skill, while it is `off`, a skill working in matter A never reads files in `matters/B/` for any other matter `B`, and the instructions close that rule with the word "Period." The skill calls this "the confidentiality guarantee the setting exists to provide." Ingrid can check the flag's value in the practice-level CLAUDE.md to see which state her firm is in.